**Q: Gong calls: which ones does discover-brand pull?**

In Tribe AI's Brand Voice plugin for Claude Cowork, the discover-brand skill uses Gong, a conversation intelligence tool, because sales call transcripts show how a brand actually communicates in practice. It searches three groups of calls. Calls tagged "won" or "closed-won" serve as examples of successful brand application. Calls tagged "demo", "discovery" or "closing" are a second group. The third comes from filtering by top performers, because their language patterns define the implicit brand voice, the voice people use in practice even when no guide spells it out.